`Anthropic.APIError` separates the failures to rethrow from the failures to retry around a streaming beta tool runner in the Claude TypeScript SDK. Unparseable tool-input JSON and a connection dropped mid-stream both make the loop throw, and neither error is an `Anthropic.APIError`. Wrap the loop in try/catch, rethrow API errors, and re-issue the turn for these two cases, with a limit on consecutive failures.

```typescript
try {
  for await (const messageStream of runner) {
    await messageStream.finalMessage();
  }
} catch (err) {
  if (err instanceof Anthropic.APIError || attempt >= 2) throw err;
  runner = client.beta.messages.toolRunner({ ...runner.params });
}
```